By day, a software vendor's help desk chats with customers on message threads, and by night it summarizes tickets through the Message Batches API, both on `claude-sonnet-5`. One shared function continues unfinished answers everywhere, and the chats have begun failing.

Resumable Messages, a Claude Platform beta (header `resumption-2026-10-08`), has special rules for message threads and for the Message Batches API, so a single generic path is not enough.

On a thread, a continue request from a paused response that has no resumption token and empty `messages` returns the 400 code `resumption_token_required`, and sending the token fixes it. When no usable token exists, the developer sends the full conversation in a new create request, unless only a `user` message is being added. The full conversation is also needed if that request returns `thread_not_found`. The nightly batch job should be checked against the batch rules separately.